Halfway through a customer-connection feature for a board-game rules assistant, a developer has posted his request and received a short reply. Unsure what to do with it, he starts copying the scope, state and return address into the browser link again.

Claude Platform OAuth (in beta) doesn't need that second copy. The back end sends all authorization parameters, along with the app's client authentication, in a `POST` to the pushed authorization request (PAR) endpoint, `https://auth.claude.com/v1/oauth/par`. A successful call returns HTTP 201 with `request_uri` and `expires_in`. The person's browser then opens the approval page with exactly two parameters, the OAuth app's `client_id` and the `request_uri` that the PAR endpoint returned:

```
https://auth.claude.com/oauth/authorize?client_id=CLIENT_ID&request_uri=REQUEST_URI
```

He deletes everything else from the link.